`ant profile list` shows the `ant` CLI's profiles and flags the active one with `*`. Running it before an `org:admin` login for Anthropic's Admin API records where to return later. When the admin work ends, the token is removed from the environment and the noted profile is reactivated. If the list had no marked profile, or the mark was on `admin`, a different profile is activated instead.

```bash
ant profile list   # note the profile marked *
# after the admin work:
unset ANTHROPIC_AUTH_TOKEN
ant profile activate <noted-profile>
```